Tomasz maintains a school timetabling tool written against raw JSON requests. He wants the cheap model that lays out the week to be able to consult a smarter one about room conflicts, and he has typed a placeholder entry with the same word, `advisor`, in both the `type` and `name` fields.

Only one of the two is right. The Claude API's advisor tool is a server-side tool in beta, and its type string carries a date suffix: `advisor_20260301`. Its `name` is the plain word `advisor`. The corrected entry for the `tools` list reads:

```json
{
  "type": "advisor_20260301",
  "name": "advisor",
  "model": "claude-opus-5-5"
}
```

The `model` here picks the advisor, the higher-intelligence model consulted for planning. The request's top-level `model` stays the executor, the faster model that writes most of the timetable. The advisor has to be at least as capable as the executor.